**What a `␛` in MCP Inspector CLI output means**

A `␛` symbol in a tool description or error message printed by the MCP Inspector CLI shows that the Model Context Protocol server sent an ESC control character, which the CLI swapped for a visible stand-in. JSON output handles such characters by escaping them in the form `\uXXXX`, which leaves the data identical once parsed. The treatment keeps a server from spoofing the window title, setting the clipboard or rewriting the terminal. It extends to all server-supplied names, descriptions, results, resources and errors, making them terminal-safe.